A product launch campaign at a small software company has just ended, and the marketing lead has to tell her director by Friday how it went and what the team should do next. She has numbers in several places but no narrative tying them together.

The `performance-report` skill in the Marketing plugin, part of Anthropic's knowledge-work-plugins GitHub repository, is built for this job. It produces a marketing performance report with key metrics, trend analysis, wins and misses, and prioritized optimization recommendations. The skill names three occasions for using it: wrapping up a campaign, preparing weekly, monthly or quarterly channel summaries for stakeholders, and translating data into an executive summary with next-period priorities. The marketing lead's case matches the first occasion, and the summary her director wants matches the third.